**I keep the orchestration mode example script in `~/scripts`. Will the agents explore that folder or my project?**

They work in whichever directory you launch from, regardless of where the file is stored. Anthropic's Python example sets the working directory for bash commands like this:

```python
WORK_DIR = os.getcwd()
```

Change into your project first and start the script from there. The commands are unsandboxed and hold the permissions of the launching process. One exception exists: when the `DOC_TEST_MODE` environment variable is set, bash gets a temporary directory holding a small Fibonacci fixture named `sample.py`, and that directory is removed on exit. The variable serves an automated test harness, so leave it unset for your own runs.